**I always just copy the URL from my address bar to share things. I did that with a Claude Code session and nobody can get in. An older link I'd sent is dead too, after I made the session private for a day and then public again.**

Both problems come from an invalid link. The share link of a Claude Code session may not match the address shown in your browser, so the address bar isn't a reliable place to copy from. A **Public** link also changes when you stop sharing and then share again, which explains why your older link died.

Open **Share** at the top of the session, select **Copy link** to get the current link, and send that one to your recipients.